December 17, 2026 is the date from which Pro, Max, and Ultra subscribers could no longer pick Sonnet 4.6 in Claude Code. From then on, Claude Sonnet 4.6 was absent from the Claude Code model list on those three plans. Developers on Team or Enterprise plans can still use it in Claude Code, while those on the affected plans are pointed to Claude Sonnet 5.5, which `/model` can switch a session to.